**`client_id_metadata_document_supported`**

An authorization server sets `"client_id_metadata_document_supported": true` in its metadata to advertise support for Client ID Metadata Documents (CIMD), where a client's ID is the HTTPS URL of a JSON document that it hosts. A server chosen for Model Context Protocol (MCP) authorization should support CIMD. In some products you have to enable it, or list the client domains that you accept. An MCP client can present the same client ID to every authorization server with CIMD support, so it doesn't register again when the MCP server changes authorization servers.